Specific error details have dedicated response types in the Anthropic Go SDK (anthropic-sdk-go), recognizable by the suffix `ErrorDetails`. Examples include `SkillNameTakenErrorDetails`, `SandboxEgressRestrictedErrorDetails`, `RequestBodyTooLargeAfterDecodingErrorDetails`, `RampLimitExceededErrorDetails`, `OrganizationOnHoldErrorDetails`, `InferenceGeoRequiredErrorDetails`, `EnforcedSpendLimitReachedErrorDetails`, `CMEKKeyDisabledErrorDetails` and `ClaudeCodeVersionTooOldErrorDetails`, among many others. All of them are defined in the `shared` package, which is also where `shared.ErrorDetailsUnion` is found.

```go
var details shared.ErrorDetailsUnion
var nameTaken shared.SkillNameTakenErrorDetails
var onHold shared.OrganizationOnHoldErrorDetails
```